**Q: Audit types in the Marketing plugin's `/seo-audit`? And the default?**

There are five, and the default is the full site audit when no type is specified. The `/seo-audit` skill in the Marketing plugin of anthropics/knowledge-work-plugins offers these:

- **Full site audit** is an end-to-end SEO review covering every part of the process.
- **Keyword research** identifies keyword opportunities for a topic or domain.
- **Content gap analysis** finds topics competitors rank for that you don't.
- **Technical SEO check** covers crawlability, speed, structured data and infrastructure issues.
- **Competitor SEO comparison** is head-to-head SEO benchmarking against specific competitors.